The Start, Build and Scale monthly spend caps ($500, $1,000 and $200,000 USD per calendar month) reach beyond the direct Claude API. They also apply on Claude Platform on AWS and on Claude Models on Google Cloud (Anthropic managed). This holds even though the Claude Console shows **Custom tier** for every organization on those two platforms. Some details vary by platform, such as how spend is counted and how to raise the cap.